**Same prompt, same model, so same answer, surely?** My grader for a Claude-powered translation tool scores outputs in one pass. Later a debug job sends the identical prompts again to capture readable transcripts. A reviewer objected and I don't see why.

The reviewer is right. Your debug job makes a second model call, which is a separate sample from the one that got graded. When you hill-climb (iterate on the app against a fixed eval, guided by its failures), you would be reading one output while the score describes another. The `/claude-api hillclimb` flow requires that a case's transcript and its score come from the same model call. Capture the transcript during the graded pass and drop the re-run.